**Keeping treasury data in the same conversation**

A treasurer named Priya is working through a funding memo with Claude. Halfway through, she needs the current debt figure, so she leaves the chat, opens the software where her company manages its treasury, finds the number, and pastes it back. She repeats this several times each afternoon and loses her train of thought.

The Embat plugin is presented with this kind of interruption in view. Its Claude marketplace listing says: "Make your treasury management system a native part of your AI workflow, without leaving the conversation." That wording is the listing's own framing of the plugin's purpose. In practice, Priya would select "Add to Claude" on the Embat marketplace page and then ask about debt, cash, or treasury forecasts in plain language in the chat. The listing says such questions are answered with the user's real numbers from Embat.